**Can I shut my laptop down if Claude has a scheduled task on a local folder?**

I set a Monday 9am scheduled task that updates the forecast model in a folder on my laptop. I assumed that "scheduled" meant it runs regardless of what my machine is doing.

That assumption doesn't hold when the files are local. For a Claude scheduled task to use a folder on your computer, Claude has to be able to access that folder, and this takes three things: the computer is turned on, it is awake, and the Claude desktop app is open. A laptop that is shut down or asleep doesn't meet the requirement, and neither does one where the app has been closed. For your Monday 9am run, leave the machine on and awake with the app running.